Two documents on a regional manager's shared drive give different sales targets, and an older note defines an active account in a third way. She cannot tell which version was approved or which one is in effect now.

In the Claude marketplace, the Business Context Skills - Automations.app plugin includes `business-context-conflict-freshness`. Its listing describes two steps. First, the skill audits business definitions, targets and notes for conflicting scope, approval, version and effective dates. Then it drafts a resolution plan.

Her problem involves all three kinds of material that the audit examines: a definition, targets and a note. Her doubts about sign-off and timing correspond to approval, version and effective dates. The listing describes the resolution plan as drafted, so that is the form of result she should expect. The plugin is added with the "Add to Claude" link on its page.